# Troubleshooting Claude Tag in an On-Call Channel

**Claude looks into posts that nobody needed investigated.**
Proactive replies (the Respond automatically setting) make Claude Tag look at every new post in the channel. That behavior suits a channel made up of alerts that deserve investigation. In a high-volume feed of warnings or deploy notices, the setting can stay on. Tell Claude in a message which types of posts to look into and which to ignore.

**Claude wrote out the rollback step and did not run it.**
Check what the admin has allowed. Claude's abilities in a channel's tool connection come from the access and permissions that the admin gives it there, and in an on-call channel they decide whether Claude performs the rollback step or writes it out for a person to run.

**A slowly growing problem went uninvestigated because it never paged.**
Set up a routine, which is scheduled work that Claude repeats. The routine compares the alerting dashboard with how it looked at the previous check and posts an investigation for whatever is new.

**The dashboard routine has posted nothing lately.**
Silence can be normal, since this routine posts only when something changed. To see whether it is set up, ask Claude for the channel's routines.

**Nobody remembers what is scheduled, or a routine is no longer wanted.**
Claude lists a channel's routines on request:

```
@Claude Which routines are set up in this channel?
```

Anyone in the channel can then change or disable a routine by naming it.